**Making one selection the terminal's, not Claude Code's**

Because Claude Code captures the mouse in its research-preview fullscreen rendering, an ordinary drag never reaches the terminal. For a single native selection that `Cmd+C` can copy, keep a modifier pressed during the drag. Most terminals use `Shift`, and so do VS Code, Cursor, and Devin Desktop, where macOS users can alternatively hold `Option` after enabling `terminal.integrated.macOptionClickForcesSelection`. iTerm2 uses `Option`, and Terminal.app uses `Fn`. An on-screen hint names the right one, though within tmux or across SSH terminal detection can fail and several possible keys are offered.